A general counsel at a furniture exporter knows the European and Californian privacy rules well. Her board asks which other countries' privacy laws the legal team should be keeping an eye on, and she wants a starting list.

The compliance-check skill, part of the legal plugin in Anthropic's knowledge-work-plugins repository on GitHub, has one. Beyond GDPR and CCPA/CPRA, it names seven regulations to monitor: LGPD (Brazil), POPIA (South Africa), PIPEDA (Canada, federal), PDPA (Singapore), the Privacy Act (Australia), PIPL (China) and UK GDPR (United Kingdom). Each entry carries a short note on what sets that law apart.

She should treat the list as a starting point. The skill states that it does not provide legal advice, that qualified legal professionals should review its assessments, and that regulatory requirements change frequently and must be verified with authoritative sources.